**Troubleshooting: type mismatches after moving a Java batch job to the beta client**

*Symptom.* A job written with the Claude Java SDK used `client.messages().batches()` for the Message Batches API. To use a beta feature, the call was changed to `client.beta().messages().batches()`, and the types no longer line up even though the class names look correct.

*Cause 1: the params import points at the wrong package.* The SDK has two classes named `BatchCreateParams`. The beta params classes, `BatchCreateParams` and `BatchResultsParams`, carry no `Beta` prefix, and only their package tells them apart from the standard ones. The pairing has to be:

| Client path | Import |
|---|---|
| `client.messages().batches()` | `com.anthropic.models.messages.batches.BatchCreateParams` |
| `client.beta().messages().batches()` | `com.anthropic.models.beta.messages.batches.BatchCreateParams` |

Look at the import block rather than the call site, because the builder code reads the same either way.

*Cause 2: result variables keep their old types.* Result classes follow the opposite convention from params classes and are renamed on the beta path. A variable declared as `MessageBatch` should become `BetaMessageBatch`, and `MessageBatchIndividualResponse`, the type of a single request's result, should become `BetaMessageBatchIndividualResponse`.

*Cause 3: the params class was renamed by analogy.* Having seen `BetaMessageBatch`, a developer may add `Beta` to the front of the params class too. Remove it. The name stays `BatchCreateParams`, imported from `com.anthropic.models.beta.messages.batches`.

*Check.* For each params class, confirm the package. For each result class, confirm the prefix.